**One test for the terminal and the Desktop app**

Half of Marcus's team works in the terminal and half in the Desktop app, so he kept two nearly identical test files for his Claude Code mod's pane. They drifted apart within a week.

A single test can cover both. `$.ui.mount`, from the `claude-code/testing` kit, draws the pane through the mod's `ui.render` hook, and its `surface` field names the app to draw for, such as `'terminal'` or `'desktop'`. Looping over the values repeats the same presses and checks in each app:

```typescript
const PANE = {
  plugin: 'hello-tabs', component: 'Pane', requestId: 'hello-tabs',
  viewport: { columns: 100, rows: 30 },
  props: { title: 'Hello tabs', isFocused: true, bodyColumns: 60,
    placement: 'inline', scroll: { offset: 0, bodyRows: 10 }, view: {} },
} as const

// inside the test body
for (const surface of ['terminal', 'desktop'] as const) {
  const ui = await $.ui.mount({ ...PANE, surface })
  await ui.press({ key: 'tab-two' })
  expect(await ui.find({ key: 'more' })).toBeDefined()
  await ui.unmount()
}
```

Marcus runs it with `claude plugin test` from the plugin directory.